A prompt writer at a telecom company has two kinds of guidance to add to a shopping agent. One is general: let the words explain and let the cards hold the data. The other is specific: when a side-by-side comparison is the right thing to show. He is unsure whether both belong in the same place.

The commerce-ui-tools skill in the commerce-builder plugin (anthropics/commerce-agents) separates them, following the layer table in commerce-architecture. Composition rules are static prompt material: which component ends a turn, that text carries the reasoning, and that cards carry the data. Each component's when-to-use line is its tool description, since in this design a component is a tool the model calls. So his general rule goes in the static prompt, and the line about when to compare goes in the description of `present_comparison`.